A long think at the start of replies is the one condition under which skipping that opening reasoning gets visible output to users sooner on the Claude API. Without that pattern there is no gain in time to first visible output, and a loss of quality remains possible. The lever in question is turning off only up-front thinking, which is available on some models at some effort levels.